A data science instructor restarts her local dev server mid-lesson and fears that the analysis she walked through an hour earlier, chart included, has vanished. In the assistant-ui quickstart for Claude Managed Agents, from Anthropic's claude-quickstarts repository, it has not.

Opening an old chat replays `sessions.events.list()` through the app's reducer, the pure function in `lib/managed-agents/reducer.ts` that turns a session's event log into chat messages. Tool calls, approvals, denials and the chart are all rebuilt from the log, so nothing can be stale. The README puts it directly: kill the server, restart, reload, and every conversation comes back, because none of it ever lived in the app. She reloads the page, picks the earlier conversation in the sidebar, and the thread is redrawn from the session's events.